`color` is an optional frontmatter field that sets the display color of a Claude Code subagent in the task list and the transcript. It accepts eight values: `red`, `blue`, `green`, `yellow`, `purple`, `orange`, `pink`, or `cyan`. The example below shows a code reviewer subagent in green.

```yaml
---
name: code-reviewer
description: Reviews code for quality and best practices
color: green
---
```